**Decision guide: what to do with `domain_already_exists` in the Claude Tag API**

A domain entry in a Claude Tag Bundle pairs a `match`, which describes the requests it covers, with an `action`, such as allowing or blocking them. The Claude Tag API (in beta, limited to Claude Enterprise organizations) refuses a request that would leave a Bundle with two entries whose `match` and `action` are both the same. It returns status `409`, the code `domain_already_exists`, and this message:

```text
another Bundle Domain of the bundle has the same match and action
```

Reordering the lists inside `match` does not make an entry distinct. The response identifies the entry you collided with in `error.details.domain_id`.

**Were you adding an entry?** Keep the one that is already there. It has the same effect as the one you wanted to create, so use the ID from `error.details.domain_id` and move on.

**Were you updating an entry?** The update did not take effect, and your entry continues to allow or block exactly what it did before the request. Ask whether the existing entry does the job that yours was meant to do after the update. If it replaces yours, delete the entry you tried to update.

**Which fields are you comparing?** Names vary by SDK language:

| Field | C# and Go | Rust |
|---|---|---|
| `match` | `Match` | `request_match` |
| `action` | `Action` | no different name |

A Go developer therefore compares `Match` and `Action` on the two entries, while a Rust developer looks at `request_match` for the matching rules.